Routing code in a swim meet timing assistant searches every Claude response for a tool literally named "computer" and never finds one, so the clicks meant for the results program are dropped.

With the computer use toolset on Claude Platform (`computer_toolset_20260801`), two fields of a `tool_use` block identify a call. The field `"toolset_name": "computer"` says that the call belongs to the toolset, and `name` holds the member tool, the individual action such as `screenshot` or `left_click`:

```json
{
  "type": "tool_use",
  "id": "toolu_017nJn3RgSCkTMwuZDb4uUov",
  "name": "screenshot",
  "toolset_name": "computer",
  "input": {}
}
```

The router should test `toolset_name` first and then dispatch on `name`. It should also loop over the whole response, because several of these blocks often arrive in one turn, which is called a batch action. The application runs them in order and returns one `tool_result` block for each.